Protocol-level statelessness, as SEP-2575 describes it for the Model Context Protocol (MCP), does not prevent anyone from building stateful applications. HTTP is the proposal's example: it is a stateless protocol, and most of the web is built on it. What statelessness does rule out is state that exists in the protocol itself. State should be specified in the request or, failing that, as a reference to state that the server or client tracks. SEP-2575 was created on 2025-06-18 and has Final status.